An aquarium-care app has a relay of its own making. When `claude-sonnet-5-6` wants a second opinion on a stocking plan, it calls a custom tool; the Go backend catches the call, queries another model and posts the answer back. The developer would like to delete that plumbing.

The advisor tool, an Anthropic-defined tool in beta on the Claude API, fits this case. It runs on the server, so an application that declares it has no `tool_result` round-trip to handle for it. The app names the advisor model in the tool declaration:

```go
Tools: []anthropic.BetaToolUnionParam{
    {OfAdvisorTool20260301: &anthropic.BetaAdvisorTool20260301Param{
        Model: "claude-opus-5-6",
    }},
},
Betas: []anthropic.AnthropicBeta{anthropic.AnthropicBetaAdvisorTool2026_03_01},
```

The request goes through `client.Beta.Messages.New`. One rule applies: the advisor model must be >= the executor, meaning the top-level model, or the API returns 400.